All outbound calls at a mining company pass through an internal gateway that rewrites headers and attaches a standard list of preview features. A plugin inventory request that works from an engineer's laptop fails with `400` through the gateway, with the same key and path.

The headers are the place to look. In the Plugins API for Claude Enterprise organizations, a request that does not send the `ce-plugins-2026-09-01` beta returns `400` when:

- Its `anthropic-version` header is missing or invalid.
- It sends a beta that the API does not recognize.
- It sends a beta that the organization does not have access to.
- It sends two betas that conflict.

The engineer should compare what leaves the gateway with what left the laptop. The remedy is to keep a valid `anthropic-version` header intact and to remove unknown, unavailable, or conflicting betas from the gateway's list for this route.